If a Jira API identifies users by `name` rather than `accountId`, and takes `description` and comments as plain-text wiki markup rather than ADF (the Cloud format), it is not Jira Cloud. Paths under `/rest/api/2/` are another sign, as is logging in by Basic auth with username and password or with a PAT token in a bearer header. These traits belong to Jira Server/Data Center. The endpoint reference of the jira-api skill in Anthropic's `claude-tag-plugins` repository lists them as differences and states that it is written for Cloud.

```
Authorization: Bearer
```